**I've built OAuth for my MCP server already. Where does sign-in with Claude fit, and who plays which role?**

Signing in with Claude uses OpenID Connect (OIDC). Anthropic is the OpenID provider, and your authorization server is the client. The OIDC sign-in doesn't replace the OAuth flow that connects Claude to your server. It runs inside that flow, so there are two requests:

- **Claude's request** goes to your authorization server and asks for access to the person's account.
- **Your sign-in request** goes from your authorization server to `auth.claude.com` and asks who the person is.

Your authorization server receives the first request and sends the second. The option is in beta, is for remote connectors with a Verified directory listing, and is set up with an OAuth app in the Claude Console.